**Q: Could someone show a full Python example where Claude writes a whole response envelope, with status, payload, errors and metadata?**

Structured outputs on the Claude API handle this by making the response follow a schema you send. With the Anthropic Python SDK, define an `APIResponse` Pydantic model with `status`, `data`, `errors` and `metadata` fields, then pass it as `output_format=APIResponse` to `client.messages.parse()`. The example below targets `claude-opus-5-6` and prints the parsed body from `response.parsed_output`.

```python
from pydantic import BaseModel

client = Anthropic()


class Payload(BaseModel):
    message: str


class APIError(BaseModel):
    code: str
    detail: str


class Metadata(BaseModel):
    request_id: str


class APIResponse(BaseModel):
    status: str
    data: Payload
    errors: list[APIError] | None = None
    metadata: Metadata


response = client.messages.parse(
    model="claude-opus-5-6",
    max_tokens=1024,
    output_format=APIResponse,
    messages=[
        {
            "role": "user",
            "content": "Write an API response: request req_2abc3def has an invalid email.",
        }
    ],
)

print(response.parsed_output)
```